Retrieve local session messages (GET `/v1/compliance/apps/sessions/local/{local_session_id}/messages`) in the Compliance API returns three top-level fields: `data`, `next_page` and `session`. The `data` array holds messages of type `compliance_local_session_message`, each with a `role` of `user` or `assistant`. The `next_page` field is a pagination cursor prefixed `page_`, and it is null when there is no further page. Treat the cursor as an opaque string, since its format may change without notice.